**Q: I've built Zoom RTMS handling for meetings and I'm now adding Video SDK support. I assume the identifier field changes between the two. Is that correct?**

That's correct. The RTMS 5-Minute Preflight Runbook in the Zoom plugin (anthropics/knowledge-work-plugins) says the ID is product-specific. Meetings and Webinars use `meeting_uuid`, while the Video SDK uses `session_id`. For the stream context, you take `rtms_stream_id` from the payload. The runbook warns that using the wrong ID field commonly breaks the handshake or the signature, so carrying `meeting_uuid` over into your Video SDK path is a mistake worth checking for. Its decision tree makes the same link, listing a wrong session ID field as one cause of handshake and auth errors.